**My understanding is that a RAG setup with Claude re-chunks and re-embeds all my documents every time someone asks something. Is that right?**

No. A retrieval-augmented generation (RAG) system splits its work into two phases. Breaking the source documents into chunks, converting those chunks into embeddings (lists of numbers that represent the text) and storing them in a vector database are all preprocessing, which happens ahead of time. The system then waits for a query.

What runs automatically each time a user submits a query is the retrieval side: the question goes through the same embedding model, the vector database finds the closest stored embedding, and the matching chunk is combined with the question into a prompt for Claude.